**Brightflag plugin for Claude: which tools deal with legal matters?**

Two search tools and one list tool: `search_matters`, `search_matter_attributes` and `list_matter_categories`. Their names point to the matters themselves, the attributes of matters and the categories of matters. The word "matter" also appears in a spend and budget tool, `get_matter_spend_and_budget`. Matter data is one of three kinds of data, with vendor and spend data, that Brightflag's Claude marketplace listing says users can interact with in Claude after connecting to Brightflag, an Enterprise Legal Management platform for corporate legal teams and outside counsel.